Priya, an executive assistant, spends Monday mornings scrolling through Outlook. She hunts for a vendor's last email, checks when the board review is booked, and compares calendars by eye to fit in a half-hour call with two directors.

The local Microsoft 365 connector for Claude Desktop gives Claude four Outlook read tools that match these chores. `outlook_email_search` searches Outlook mail, so it finds the vendor's message. `outlook_calendar_search` searches calendar events, such as the board review. Two tools handle scheduling: `find_meeting_availability` finds free meeting times, and `outlook_find_available_time` finds open time slots for a meeting between the user and specific participants, which fits the call with the two directors.

When the connector's entry has no `scope` field, it requests a standard read set of Microsoft Graph scopes (permissions) at sign-in. That set includes `Mail.Read`, `Mail.Read.Shared`, `Calendars.Read`, and `Calendars.Read.Shared`.